**Triage reference: where to fix each connector sign-up problem**

Sign-up from your connector lets people choose **Continue with Claude** in a dialog box when they add the connector. It belongs to Signing in with Claude, a Beta Service. The symptoms below are grouped by the place where the fix is made.

**In the Claude Console or the listing**

- *The connector isn't under the OAuth app's **Connectors**, or has no test button.* One Claude account needs two roles, Console Admin and a role that manages the listing. The listing has to be published and **Verified**, with no more than one server address and an **Authentication requirement** of **Always required**. The connector can't display a form in Claude before connecting.
- *A tester can't sign in while **Who can link** reads **Test users only**.* Put the tester's email address on the app's **Test users** list.

**On your authorization server**

- *Claude's request has vanished when the person comes back.* Replace `SameSite=Strict` on the session cookie with `SameSite=Lax`. A server that resets the session at login needs to move the request into the new session.
- *A form post leaves the browser on your page.* A `form-action` directive in your Content Security Policy can block the redirect. Allow `https://auth.claude.com` and the origin of Claude's `redirect_uri` in it.

**Across browser, support and server**

When the dialog box's two options act identically, work through the causes in this order:

1. The browser has a session in your product, and your server may jump to the permission screen either way. Log out, then retry.
2. Your authorization URL already carries an `idp_hint` value, so Claude leaves out `idp_hint=claude`. Let Anthropic support know.
3. Your server ignores the parameter. Inspect the code that handles `idp_hint`.